**Using `bedrock-mantle` from a PHP application**

Amazon Bedrock can be reached in two ways from the Anthropic PHP SDK, `bedrock-mantle` and `bedrock-runtime`. For `bedrock-mantle`, the developer names an AWS region and hands it to a constructor by parameter name:

```php
// $myRegion is the AWS region to use
$client = new Anthropic\Bedrock\MantleClient(awsRegion: $myRegion);
```

The class for this path to Claude is therefore `Anthropic\Bedrock\MantleClient`, and the pattern to remember is `new MantleClient(awsRegion: ...)`.